**Creating or changing one member's usage credit cap in Claude Enterprise**

Whether a member has no personal limit yet or already has one that needs changing, an admin makes the same call in the Claude Enterprise Admin API (public beta; Enterprise plans with usage credits enabled). An existing per-user override is overwritten in place, and otherwise a new one is created, because the endpoint behaves as an upsert. That endpoint is `POST /v1/organizations/spend_limits`. It answers with a SpendLimit object reflecting the written override, and the key sent in the `x-api-key` header must carry `write:spend_limits`.